# What Claude Code Saves When You Run In-Session Commands

Most commands that you run inside a Claude Code session persist the choice you make. This reference shows what is written and where.

| Action | Result |
| :- | :- |
| Change most options in `/config` | Saved to `~/.claude/settings.json` |
| Change the output style in `/config` | Saved to `.claude/settings.local.json` |
| Change a global config option in `/config` | Saved to `~/.claude.json` |
| Choose a model in `/model` | Saved as your default for new sessions |
| Press `s` on a model's row in `/model` | Applies to the current session only |

In these paths, `~/.claude` is the folder in your home directory, and a bare `.claude` is the folder inside the project. The user file affects you in every project on the machine, while the local file affects you in that one project.

The `/config` menu, available in the terminal interface, covers personal options only. Its **Config** tab shows a small selection that includes theme, editor mode, and verbose output, and it leaves out the other settings keys. A single option can be set without opening the menu by adding `key=value` to the command, as in `/config verbose=true`.

With `/model`, pressing `s` keeps a trial from replacing your default, but it is still a model switch. Prompt caches in Claude Code are separate for each model, which means that the first request sent after a mid-session switch reads the whole conversation again without the cache.